A chess-analysis site uses one constant, 8000, for two settings in its Claude API calls: the reasoning allowance and the output cap. Requests for deep game reviews return HTTP 400.

In extended thinking, where Claude reasons before answering, `budget_tokens` must be less than `max_tokens`. A request with `budget_tokens` greater than or equal to `max_tokens` returns a 400 validation error, so equal values fail. These fields satisfy the rule:

```json
{
  "max_tokens": 8000,
  "thinking": {"type": "enabled", "budget_tokens": 5000}
}
```

This form is removed on Claude Opus 5.6, Claude Sonnet 5.6, Claude Opus 5.5, Claude Opus 5, Fable 5/5.1/5.2 and Opus 4.8 and 4.7. On those models it returns 400 whatever the numbers are, and the site should send `thinking: {type: "adaptive"}` instead.